# Worked example: one problem set, two ways of asking Claude

A student using the Claude app has six algebra problems to work through and wants to stay within the plan's usage limits.

**First approach.** The student types "help with math" and has to follow up with the topic and level. Each of the six problems then goes in its own message. After the third, the student realizes that the working should be shown and sends another message asking for it. Counting the opener, the clarification, six problems and the correction, that makes nine messages.

**Second approach.** Before opening the chat, the student answers three planning questions:

- What specific help is needed? Solutions with the working shown.
- Can related questions be combined? Yes, all six problems belong to the same set.
- What background can be given upfront? The course level and the method taught in class.

The resulting draft reads: "I'm in an introductory algebra course, and we solve systems of equations by substitution. Solve the six problems below with that method and show each step." All six problems follow in the same message. The student rereads the draft for clarity and completeness, notices that problem four is missing an equation, and fixes it before sending.

**What changed.** Planning reduced the number of back-and-forth messages. Clear, detailed instructions with relevant context replaced a vague query that required clarification. Batching, which means grouping related tasks or questions in a single message, replaced six separate sends with one. The review caught an omission that would have needed a follow-up message.